# Worked example: reading a web fetch response from the Claude Messages API

A user asks Claude to analyze `https://example.com/article`, and the request includes the web fetch tool with `"citations": {"enabled": true}`. The fetch occupies two consecutive blocks in the response's `content` array.

```json
{
  "type": "server_tool_use",
  "id": "srvtoolu_01234567890abcdef",
  "name": "web_fetch",
  "input": { "url": "https://example.com/article" }
},
{
  "type": "web_fetch_tool_result",
  "tool_use_id": "srvtoolu_01234567890abcdef",
  "content": {
    "type": "web_fetch_result",
    "url": "https://example.com/article",
    "content": {
      "type": "document",
      "source": {
        "type": "text",
        "media_type": "text/plain",
        "data": "Full text content of the article..."
      },
      "title": "Article Title",
      "citations": { "enabled": true }
    },
    "retrieved_at": "2025-08-25T10:30:00Z"
  }
}
```

The first block is the call, and the second is its outcome. They are linked because `tool_use_id` repeats the call's `id`. Inside the `web_fetch_result` are the `url`, a `document` block with `source`, `title` and `citations`, and the `retrieved_at` timestamp.

Next come text blocks. One that cites the fetched text document has a `citations` array with entries like this:

```json
{
  "type": "char_location",
  "document_index": 0,
  "document_title": "Article Title",
  "start_char_index": 1234,
  "end_char_index": 1456,
  "cited_text": "Artificial intelligence is poised to revolutionize healthcare delivery..."
}
```

The entry identifies the document by index and title, locates the passage by character indexes, and quotes it. It appears only because the request opted in: web fetch citations are disabled by default, whereas web search citations are always enabled.

Last, the `usage` object accounts for the request. Next to the token counts, `server_tool_use.web_fetch_requests` shows that one fetch took place:

```json
"usage": {
  "input_tokens": 25039,
  "output_tokens": 931,
  "server_tool_use": { "web_fetch_requests": 1 }
}
```